A deploy pipeline at a sales-call coaching product flips a client to live traffic the instant its smoke test passes. The first approved client, a solar installer, is next, and the vendor holds the storage bucket. The release engineer asks what "passes" should mean and whether the flip can be immediate.

For a platform's first Enterprise Frontier Safeguards (EFS) customer, real requests wait until the setup is verified. When the platform holds the bucket, the pipeline needs two gates after it sends harmless test requests with the customer's user profile ID through the workspace with EFS on:

1. New objects appear under `slab/` or `safeguards-data/slab/` in the bucket.
2. Ten minutes pass after the first new object.

Real traffic starts only then. A different check applies if another workspace already sends data to that bucket, or if the customer holds their own bucket.